Claude Cowork is part of the Claude product lineup, next to Chat in Claude.ai, the API, and Claude Code. For enterprises, what sets it apart is a combination of four things: access to local files (which requires the Claude Desktop app), connectors to tools that teams already use such as Slack, Google Workspace, and M365, a plugin ecosystem of repeatable workflows that organizations can curate and govern, and scheduled tasks that run on a cadence.